Branches that nobody on the team created keep appearing in the repository of a crossword-puzzle app. The culprit is an agent meant only to fix lint warnings, and four of its sessions are still active. The lead developer has no explanation yet and doesn't want to wait for one before stopping the damage.

On a self-hosted Claude Managed Agents server, pausing the agent is the tool for this moment. A pause interrupts the sessions that are running and refuses new work until someone unpauses the agent. It is requested with `POST $ANTHROPIC_BASE_URL/v1/agents/{agent_id}/pause`.

There are two cautions. A pause can't stop a compromised sandbox, so the developer may have to stop that sandbox separately. It also ends the agent's session sandboxes, and unpausing won't recover their processes, logs or files outside a `/workspace` volume.